The activity-analyzer and meeting-analyzer agents are both part of the Glean plugin for Claude. The first analyzes user activity data in order to categorize it by priority, identify patterns and extract accomplishments. The second searches and analyzes meeting transcripts, pulling out decisions, action items and key discussion points.